**`status` is `failed` but `current_value` is `null`, and I have no matching event. What am I looking at?**

Your store lacks an attestation as Failed (`control_failed`). In the Compliance API's Security posture daily check, this applies when the newest stored activity for the control is missing or has a value other than `control_failed`. The verdict is Look into: follow the placeholder rules, and act once when `status` leaves `failed`.

The placeholder rules also apply when the response shows an attestation but you have no stored activity, or only ones older than `attested_at`. A placeholder is a stand-in kept apart from stored activities. In both cases, read the Activity Feed again, and store and flag the placeholder only if nothing arrives within 15 days. On your first run, store it at once, with no review.